The finance lead at a ticketing startup is reviewing a planned change to the company's coding agent. Today the main agent, running Claude Fable 5.1, pauses whenever it delegates to a helper agent. The engineers want it to keep going. He asks whether the bill will rise, whether it might fall, and whether the code will get worse.

The expected gain is speed. On coding tasks, letting the Claude Fable 5.1 lead agent continue while its subagents (the helpers) run lowers average time to completion, at similar quality, similar token usage, and similar cost. So the startup should budget about the same spend and expect comparable results, delivered sooner on average. The improvement is an average rather than a promise for each job: Claude Fable 5.1 still often waits, and the savings come from runs where it turns to other work.